**Annotated listing: two calls and a three-way branch (Python SDK)**

The listing below uses cache diagnostics, a Claude API feature that compares a request with its predecessor to explain prompt cache misses. Numbered comments match the notes underneath.

```python
import anthropic

client = anthropic.Anthropic()
SYSTEM = "You are an AI assistant analyzing a large document. <document>...</document>"

r1 = client.beta.messages.create(  # (1)
    model="claude-opus-5-6",
    max_tokens=1024,
    cache_control={"type": "ephemeral"},
    system=SYSTEM,
    messages=[{"role": "user", "content": "Summarize section 1."}],
    diagnostics={"previous_message_id": None},  # (2)
)

r2 = client.beta.messages.create(
    model="claude-opus-5-6",
    max_tokens=1024,
    cache_control={"type": "ephemeral"},
    system=SYSTEM,
    messages=[  # (3)
        {"role": "user", "content": "Summarize section 1."},
        {"role": "assistant", "content": r1.content},
        {"role": "user", "content": "Now summarize section 2."},
    ],
    diagnostics={"previous_message_id": r1.id},
)

diagnostics = r2.diagnostics
if diagnostics is None:  # (4)
    print("No divergence detected.")
elif diagnostics.cache_miss_reason is None:  # (5)
    print("Comparison still pending.")
else:
    print(f"cache_miss_reason: {diagnostics.cache_miss_reason.type}")
```

1. The path includes `beta`. Cache diagnostics has stable status, yet the Python SDK takes the `diagnostics` argument on `client.beta.messages.create(...)`. A streamed call uses `client.beta.messages.stream(...)`.
2. `cache_control` switches on prompt caching for this first call, and the `diagnostics` object opts it in to diagnostics. `None` says that no earlier response exists for comparison.
3. The follow-up keeps the same `model`, `system` and `cache_control`. Its history holds the first question, Claude's reply taken from `r1.content`, and the new question, while `r1.id` identifies the response to compare against.
4. Because this request referenced an earlier `id`, a `None` here means that the API detected no divergence.
5. A `None` one level deeper is weaker news: the comparison had not finished yet. Only after both checks is it safe to read `.type`.